The `VideoSource` class in the Zoom plugin's Send Raw Video example starts out at 1280x720 and 30 fps, with no sender.

```cpp
VideoSource::VideoSource()
    : m_sender(nullptr)
    , m_sending(false)
    , m_width(1280)
    , m_height(720)
    , m_fps(30) {
}
```

Those defaults are overwritten with the `width`, `height` and `frame` (frame rate) fields of a suggested `VideoSourceCapability&`. The suggestion arrives together with an `IVideoSDKVector<VideoSourceCapability>*` of supported capabilities and the `IZoomVideoSDKVideoSender*` that the class keeps. All three are delivered by the Zoom Video SDK for Windows through `IZoomVideoSDKVideoSource::onInitialize`.